**`C0456EFGH` versus `slch_`: two kinds of channel identifier**

Values such as `C0456EFGH` and `T0123ABCD` show up in the example response for a Slack channel set up for Claude Tag, but the request path of the Claude API's beta Get Slack Channel endpoint expects a different string, one beginning with `slch_`. The first value is a `channel_id` and the second a `workspace_id`. Both are kept apart from the top-level `id` field, inside the nested object named `slack`.